Templates and surveys for Zoom webinars have their own OAuth scopes in the granular scopes reference that the Zoom plugin carries in the anthropics/knowledge-work-plugins GitHub repository. Besides the base scope, every endpoint here is listed with an `:admin` form and a `:master` form, for instance `webinar:write:template:admin` and `webinar:write:template:master`.

```
Create a webinar template   webinar:write:template
List webinar templates      webinar:read:list_templates
Get a webinar survey        webinar:read:survey
Delete a webinar survey     webinar:delete:survey
```